**Q: A Zoom Rivet sample points me to a Team Chat docs link containing `team-chat-apps`. I suspect that's an outdated path. Am I right?**

Your suspicion matches what the Rivet SDK skill in the partner-built Zoom plugin for Claude (GitHub repository anthropics/knowledge-work-plugins) observed. Among its contradictions and drift notes, the skill records that some Zoom Rivet docs and samples refer to older Team Chat documentation paths, specifically `team-chat-apps`, while the current docs may use updated routing. The skill words this as a possibility: it says the current docs may be routed differently, and this drift note gives no replacement path. A `team-chat-apps` link in a Rivet sample is one of the older references the skill flagged.